# Decision guide: bringing another tool's instructions into Claude Code

Claude Code takes persistent project instructions from `CLAUDE.md`. If your rules were written for another coding tool, four routes can get them to Claude.

| Your situation | Route |
| :- | :- |
| You want a generated `CLAUDE.md` that draws on existing rules | `/init` |
| You want a supported coding agent's configuration carried over | `/import` |
| `AGENTS.md` stays the shared file, and Claude isn't reading it directly | `@AGENTS.md` in a `CLAUDE.md` beside it |
| Same, with nothing Claude-specific to add and nobody on Windows | `ln -s AGENTS.md CLAUDE.md` |

**`/init`** incorporates the relevant parts of Cursor rules (`.cursor/rules/` or `.cursorrules`) and Copilot rules (`.github/copilot-instructions.md`). Setting `CLAUDE_CODE_NEW_INIT=1` extends it to `AGENTS.md`, `.devin/rules/`, `.windsurf/rules/` or `.windsurfrules`, and `.clinerules`.

**`/import`** appends instruction files such as `AGENTS.md` to the matching `CLAUDE.md` as a one-time copy. MCP servers, commands, subagents, and skills come along too.

**The `@AGENTS.md` line** is for projects that also have a `CLAUDE.md`, for setups where **Project instructions** is `claude-md`, and for sessions that can't load `AGENTS.md`.

**The symlink** is created without any output on success, and Claude reads through it. The Edit and Write tools won't write through the link, and their refusal directs Claude to `AGENTS.md`. Choose the `@AGENTS.md` line if you or anyone cloning the repository uses Windows. Symlink creation there requires Administrator privileges or Developer Mode, and without `core.symlinks` enabled Git checks the link out as plain text, leaving a one-line `CLAUDE.md` in place of your instructions.